Amazon Bedrock, where Thomson Reuters deploys Claude, lets the company rapidly test and deploy new Claude models while maintaining strict security standards, according to Anthropic's case study. Thomson Reuters CTO Joel Hron said, "Amazon Bedrock lets us test new models the day they're released. It's essential to our development process." The case study adds that Bedrock provides the security infrastructure needed for sensitive professional data.